Two unproven domains in one edit mean two rounds of DNS work. When you save a change to a live Linked billing app, a feature of the Claude Platform OAuth beta, the Claude Console may list domains it needs proof for. You take the first, publish the TXT record supplied for it, click **Check**, and then click **Next domain**, repeating for the second before **Continue**. Each round is finished only when the domain's label reads **Proven**.